While doing a real task with AI, a teacher can log how the request was framed and whether the prompt was revised. The log also captures where the output was right and where it was wrong, thin, or missing something, which pieces were kept, changed, or discarded and for what reason, and what only the teacher could contribute. Claude Academy's AI Fluency for K-12 Educators course assigns this note-taking as Part II, "Run the full workflow," of its end-to-end exercise on the four Ds: Delegation, Description, Discernment, and Diligence.